To pick out advisor activity among a session's events in Claude Managed Agents (beta), match on a name, remembering that the field varies by event. Lifecycle events for the thread use `agent_name`, whereas the `agent.thread_message_received` event bringing guidance to the primary thread uses `from_agent_name`. The value in both is `anthropic.advisor`. That is the name of the short-lived thread the platform creates per consultation, which terminates on its own afterward. The feature does not exist on Amazon Bedrock.